A business with neither a CRM nor an accounting tool connected can still end up with written lead criteria after one correction pass. Two lines from the owner about the work they accept, their customers, their travel range and their minimum worthwhile job are enough to sort on. An owner who prefers not to answer gets a draft built from the services, locations and sizes in incoming inquiries, confirmed a single time. Anthropic's Small Business plugin treats this no-connector route as fully supported in its speed-to-lead skill.